**Q: What is "Claude for Investing Teams"? I saw the name and can't tell whether it's a product or an event.**

It is an on-demand webinar from Anthropic. The session starts from the observation that investing runs on documents, and it names them: CIMs (confidential information memoranda), data rooms, filings, models, memos and LP (limited partner) letters. It shows investment professionals at private-markets firms how Claude handles that document-heavy work in practice, across the workflows that deal teams run every day. The featured speakers are Peter Nolan, Head of Asset & Wealth Management at Anthropic; Jonathan Kim, Asset & Wealth Management GTM at Anthropic; and Victoria Yeow, Private Equity Principal at Apollo.